After a shopping or merchant agent based on the open-source Claude for commerce blueprint exists, the next piece of work is often a single additional flow. That flow needs its skill copied in, the tools it calls connected, and some initial eval cases so it can be tested. The blueprint's Claude Code plugin handles all three in one command:

```
/add-commerce-flow
```

It adds one flow, and its target is an agent that is already in place.